A developer running a chat assistant for a chemistry tutoring site notices that some student questions come back refused. She has written a wrapper that catches each refusal, sends the same request to a second model, and stitches the result into her UI. The wrapper works, but it is more code to maintain.

Server-side fallback on Claude Platform does this job inside the API. When a request is refused, the Claude API retries it on another model and returns one response, so her application handles a single reply. The request field that controls the feature is `fallbacks`.

The feature is in beta, so her requests need the beta header `server-side-fallback-2026-07-01`. It is offered in beta on two platforms: the Claude API and Claude Models on Google Cloud (Anthropic managed). If her tutoring site calls Claude through either one, on a supported model such as `claude-sonnet-5-5`, she can use it.